# Walkthrough: a greenhouse assistant assembles its follow-up request

A greenhouse assistant built on the Claude API offers three client tools, meaning tools that the application runs itself. In one turn, Claude calls all three through `tool_use` blocks: `camera_snapshot` (`toolu_01`), `open_vent` (`toolu_02`) and `read_humidity` (`toolu_03`). The camera returns a picture, the vent opens with nothing to report, and the humidity sensor times out.

The next request is built in order. It starts with the earlier messages. The `content` of Claude's response follows, unmodified, as an `assistant` message. Last comes a `user` message holding one `tool_result` for every call, including the one that failed:

```json
{
  "role": "user",
  "content": [
    {
      "type": "tool_result",
      "tool_use_id": "toolu_01",
      "content": [
        { "type": "text", "text": "Bench 4, north side" },
        {
          "type": "image",
          "source": {
            "type": "base64",
            "media_type": "image/jpeg",
            "data": "/9j/4AAQSkZJRg..."
          }
        }
      ]
    },
    { "type": "tool_result", "tool_use_id": "toolu_02" },
    {
      "type": "tool_result",
      "tool_use_id": "toolu_03",
      "content": "Humidity sensor did not respond",
      "is_error": true
    }
  ]
}
```

Each block points back to its call by copying that call's `id` into `tool_use_id`. The snapshot travels as an `image` block in a content list, next to a caption; the base64 data is shortened here. The vent result has only `type` and `tool_use_id`, which is valid because `content` and `is_error` are both optional. The sensor result uses a plain string and sets `is_error` to `true`, the flag for a failed tool or an invalid call.

A content list can hold `text`, `image`, `document` and `search_result` blocks. Members of the computer use and browser use toolsets are the exception: their results take only `text` and `image`, and a browser use result may add one `browser_state` block.

The request goes out with the same `tools` as the first one.